Oksana inherited a proxy at an insurance broker from a colleague who left no notes. She cannot tell whether it rewrites the token counts that come back from the model provider, and reading through its plugins would take days.

A side-by-side comparison settles it. For Claude Desktop on 3P (third-party), the proxy is the LLM gateway, and it must return the provider's `usage` object unchanged. To check, Oksana picks one request and finds the `usage` object in the gateway's upstream response log. She then compares it with the `usage` object that the client receives for the same request. The two should be identical, including `cache_creation_input_tokens` and `cache_read_input_tokens`. A difference matters because the session counts the conversation's tokens from the latest response's `usage`, and with the cache fields missing it undercounts and requests reach the provider's limit before the session compacts.